"What is this?" is the first question that a plan from the html-plan plugin answers. The reply takes the form of a short name, accompanied by the user's own words placed under "Why". A person looking for their own wording on the page will find it there. This part of the html-plan page is called the Title, and it heads the tree of claims above levels 1, 2 and 3.